Nothing is retained across the whole customer-facing organization of a Claude-based survey analysis vendor, thanks to an older arrangement. A developer wants the staff's new organization to inherit that and wonders whether the order of setup steps makes a difference.

It does. The arrangement is organization-wide Legacy zero data retention (Legacy ZDR), and the new organization is an internal organization, created so that staff use of Claude gets Enterprise Frontier Safeguards (EFS, in beta). Legacy ZDR is copied only when the EFS terms are accepted before the organization is created. With the steps reversed, no copy takes place.

Even in the right order, there is a wait. If the portal says that it copies ZDR, hold off on sending requests until Legacy ZDR is on, since anything sent from the new organization before then is retained. The vendor's other organizations aren't affected.